The **Access** picker of the Claude Desktop Microsoft 365 connector does not restrict reading by itself. Clearing a **Default** (pre-selected) read permission on the **Microsoft 365** card of the Claude for Government Config page does not stop Claude from reading that content, because Microsoft Entra grants every permission approved for the application, requested or not. To block the content, revoke every permission that reads it, including a `ReadWrite` one such as `Mail.ReadWrite`, or give a group less read access.